# Exact match or model grader: how Anthropic scored two kinds of Claude agent test

A quality number means something only alongside its scoring method. Two of Anthropic's agent workloads used different ones.

## Exact match against gold labels

The 20-issue triage job on Claude Sonnet 5 compared answers with known correct labels. Its answers drew on a fixed vocabulary. The one-line instruction began `Finish with exactly one line in this form: DECISION | LABEL | REASON`, restricted DECISION to `triage-now`, `needs-info` or `close-duplicate`, took LABEL from seven listed values, held REASON to one clause under 15 words, and ended `Output nothing after that line.`

That template was the cheapest of three tried in August 2026 (prompt caching on, means of three runs). It cost 13% less per run than a two-line answer, on 39% fewer output tokens. A six-section memo cost 2.8 times as much as the template and used six times the two-line output tokens. The `max_tokens` caps, 700 for the short formats and 3,000 for the memo, were never hit.

The same job, on August 19, tested a public GitHub MCP server attached through the MCP connector, with no tool search tool. Scores were 17, 16 and 16 whether the toolset was loaded ($0.70 per run) or deferred ($0.56, 20% less). Loaded runs called `issue_read` 3 or 4 times each, and deferred runs called no server tool.

## A model as grader

The internal Claude Managed Agents set has 79 scripted tasks in eight areas, five attempts per task and model, with tool calls answered by the test. Claude Sonnet 4.6 graded once, and one unmet checklist line failed the attempt. Claude Haiku 5.5's 91% to 93% (October 8 and 9, 2026) and Claude Haiku 4.5's 63% (October 8) are tied to that grader.